Feature-created projects, meaning projects that claude.ai itself creates for one of its own features, can't be reached through the project tag endpoints of the Admin API. A project tag is a label such as `cost_code` that a Claude Enterprise organization uses to classify usage and cost. Sending the ID of a feature-created project to read or set those labels produces a `404` error. The endpoints are in beta and open to eligible Claude Enterprise organizations.